Thinking with tool use on Claude Platform means that a single agent does both: it calls tools, and Claude reasons after one call and before the next. Anthropic's example "Build an agent that thinks across tool calls" constructs such an agent around an inventory task. The combination carries one firm requirement. During a tool loop, the application has to send the thinking blocks, the parts of a response that hold the summary of Claude's reasoning, back to the API.